Project tags, the beta feature on Claude Enterprise plans for reporting project spend by cost code, don't cover every Claude surface. They don't apply to Claude for Office, Claude in Chrome, Claude Design, Claude in Slack and Microsoft Teams, Artifacts, voice mode, the Claude API, or the Claude Console. Claude Code on the web is excluded except in projects on the new version. Claude Code used through Amazon Bedrock, Google Cloud Vertex AI, a gateway, or an API key is excluded too.